T6, the `argv[1]` path-handling threat, was rated "unknown" for likelihood in the bootstrap draft from the sample run of the Claude Cookbook vulnerability detection agent (April 22, 2026). The agent, built on the Python Claude Agent SDK with `claude-opus-4-7`, had only the code of `canary.c` at that point. It saw that the program opens any readable path with no canonicalization or allow-list, including symlinks and device nodes. It declined to assign a level because the likelihood depends on the privilege of whoever invokes the binary.